**All traffic fails, yet liveness looks fine**

A Claude apps gateway deployment can lose all its traffic while the liveness probe on `/healthz` never stops passing. This happens during a Postgres outage when routing sends requests only to replicas marked ready. The gateway process could still serve inference to signed-in developers, but no replica qualifies, because they all drop out of readiness together and stay out until the database is back. Behind this is the default behavior of the readiness probe `/readyz`, which turns not-ready the moment Postgres can't be reached.